An account manager at a marketing agency faces a client question that one lookup won't settle: it needs search clicks, then on-site behavior, then page speed, then keyword rankings, examined in sequence. The Windsor.ai for Organic Traffic plugin for Claude includes an agent for this kind of job, named `organic-traffic-analyst`. Its Claude marketplace listing describes it as an "organic search and SEO analyst for Windsor.ai" and says to use it for multi-step work. That work runs across Google Search Console, Google Analytics 4 (GA4), Google Business Profile, Bing Webmaster Tools, PageSpeed Insights and the SEO tools. The manager's four steps correspond to Search Console, GA4, PageSpeed Insights and the SEO tools, all of which fall within the agent's stated range.